**Q: Tool calls on my self-hosted Managed Agents worker are executing strictly one after another. I expected parallel execution out of the box. What controls this?**

Sequential execution is the default. The `ant` CLI worker for Claude Managed Agents (beta) has a `--max-concurrent-calls` flag that caps how many tool calls of a session can run at the same time, and it defaults to `1`.

A higher number lets calls run concurrently, under the same rules as in the SDK. The value `-1` removes the limit.

```bash
ant beta:worker poll --max-concurrent-calls 4
ant beta:worker poll --max-concurrent-calls -1
```

When `ant beta:worker poll` delegates to an `--on-work` script, it ignores this flag, and you pass it to the `ant beta:worker run` command that the script starts.